**Which ports does the self-hosted Agent Proxy open, and who should reach them?**

Claude Code's self-hosted Agent Proxy (beta) has two listeners, on different ports:

| Listener | Variable | Default |
| :- | :- | :- |
| Listener | `SELF_HOSTED_AGENT_PROXY_LISTEN_ADDR` | `:8080` |
| Health listener | `SELF_HOSTED_AGENT_PROXY_HEALTH_ADDR` | `:8081` |

Runners and sessions connect to the first one the way they would to an HTTPS proxy. The health listener speaks plain HTTP, so it is best bound to `127.0.0.1`. If it has to be reachable from other machines, open it only to your monitoring, your probes, and your load balancer's health checks. Each variable accepts `host:port` or `:port`.